**Q: My MCP server pushes a sampling request down the SSE stream in the middle of a tool call. That worked on 2025-11-25. Still fine on 2026-07-28?**

Not anymore. Streamable HTTP in Model Context Protocol (MCP) versions `2025-03-26` through `2025-11-25` let servers send such requests on Server-Sent Events (SSE) streams. In revision 2026-07-28, the server MUST NOT send independent JSON-RPC requests on the SSE response stream.

Server-to-client interactions, namely sampling, elicitation and list-roots, now follow Multi Round-Trip Requests (MRTR, SEP-2322). They are embedded as input requests inside an `InputRequiredResult` and are not delivered as separate requests on any stream. The server returns that result containing `inputRequests`, and the client retries the original request with the matching `inputResponses`.